**Can my organization rely on the Activity Feed indefinitely?**

*I thought the Claude Compliance API's activity history stayed around as long as our account exists. Is there a cutoff?*

There is. Activity Feed records are retained for 6 years, and Anthropic controls that period. If your legal-hold or audit horizon for activity metadata is longer than 6 years, export Activity Feed pages to your own archive as you ingest them.

The same advice covers local session transcripts, the records of sessions on users' machines: export them at ingestion when you need them beyond 6 years. Those transcripts can expire sooner, since a finite custom conversation retention period replaces the 6-year default and organizations with HIPAA readiness enabled keep them for 30 days.